`allow_large` is an option on the Read tool in Claude Code, added in version 2.1.296 on October 9, 2026. With it, Claude can read a text file past the usual size limits in a single call. It is meant for cases where two conditions hold: Claude needs the whole file, and the context has room for it.